**Q: Claude 4 Invite Sweepstakes: where did the referral link come from?**

Each entrant found it at https://claude.ai/invite. During the entry period, which ran from May 22, 2025 at 9am ET through June 4, 2025 at 9am ET, you logged into your Claude.ai account and navigated to that address to see a referral link unique to you. Finding the link did not produce an entry on its own. An entry in Anthropic's sweepstakes pool came when a unique person used your link to sign up for a first-time Claude.ai account and then sent Claude at least one message.